**Prompts in the Model Context Protocol**

The Model Context Protocol (MCP) lets a server offer prompts to the clients that connect to it. An MCP prompt defines a set of user and assistant messages that the client can use. The server holds the definition, and the client asks for it when it is needed.

On the client side, prompt functionality consists of two abilities. The client can list every prompt that the server makes available, and it can retrieve one specific prompt with variables interpolated into it. Interpolation means that values supplied by the client are inserted into the prompt text before the messages are returned.

A prompt moves from idea to use in a fixed order. The author first writes a prompt that is relevant to the server's purpose and evaluates it. The prompt is then defined inside the server, which in Python is done with the `@mcp.prompt` decorator. From that point a client can request it at any time, providing arguments that the prompt function uses to customize the content.

Evaluation comes before definition because of the standard that these prompts are expected to meet. A prompt placed in an MCP server should be high quality, well-tested, and relevant to the overall purpose of that server.

The result is a prompt that is reusable and parameterized: one definition produces different text for different arguments. Because the definition lives in the server, it can be shared across different clients and use cases, and this makes the MCP server more versatile.